A missing `role-to-assume` setting was the problem recorded for the issue-polling workflow in Anthropic's archived riv2025-long-horizon-coding-agent-demo repository. According to the repository's LEARNINGS.md, it was caught and repaired during deployment, so the later audit of hardcoded workflow values listed nothing left for a new fork to replace in that file. The setting had been absent from the `check-session-health` job of `issue-poller.yml`.